**What happens in the build phase of Anthropic's FDE agent playbook?**

Phase 3 of the playbook from Anthropic's forward deployed engineering (FDE) team is called "Build, evaluate, and prove it in production." The team builds an agent prototype, creates the evals, and hillclimbs the agent against them, which means improving it iteratively as measured by those evals. The phase also covers setting up production and running the agent in production shadow mode, alongside the team that does the work today. The go/no-go decision is not part of this phase. It belongs to Phase 4, Go live, where it is made based on the evidence.